# Notes for network engineers: egress addresses and the Claude Enterprise IP allowlist

The IP allowlist in Claude Enterprise (beta) is evaluated on Anthropic's side. For every covered request, Anthropic compares the request's public IP address with the organization's list of ranges and denies the request when the address isn't allowed. The network team's task is therefore to know which public address each kind of Claude traffic leaves from.

## Clients to account for

The list covers Claude in a browser, the desktop apps, the mobile apps, Claude in Chrome, the Office add-ins, Cowork, and Remote Tools. Claude Code is covered when users sign in with their Claude account. Connectors and artifacts in these apps are included, apart from artifacts that a user shared outside the organization. Claude Design, Claude in Slack, and Claude Academy are outside its coverage.

## Hostnames to trace through the proxy

Check the outbound address for each of these hosts:

```
claude.ai
api.anthropic.com
bridge.claudeusercontent.com
```

Four features connect through `bridge.claudeusercontent.com`: Claude in Chrome, Cowork, Remote Tools, and work across apps in the Office add-ins. If the proxy sends that host out through a different address from the other two, that address needs an entry on the allowlist too. As an illustration, a proxy might use `203.0.113.5` for the first two hosts and a separate gateway for the third. Both addresses belong on the list.

## Paths that skip the corporate network

Mobile data, home Wi-Fi, and laptops that are off the VPN remain blocked from the organization until the device connects through a listed network. Those users aren't signed out of Claude altogether: other organizations and a personal account stay usable.